Is the agent following a named line of development, or is it frozen at one exact snapshot of the code? Hana, a release manager, needs that answer before she signs off on a build.

In the Anthropic Terraform provider, a public beta, the `anthropic_beta_deployment` data source reads a configured instance of an agent. For an attached repository, `resources.github_repository.checkout` gives the branch or commit to check out. It has two nested attributes: `branch`, whose `name` is the branch name, and `commit`, whose `sha` is the full commit SHA. If neither was chosen, the checkout defaults to the repository's default branch. Hana's deployment pins a commit on its first resource, so she reads the SHA:

```terraform
data "anthropic_beta_deployment" "release" {
  deployment_id = var.deployment_id
}

output "pinned_sha" {
  value = data.anthropic_beta_deployment.release.resources[0].github_repository.checkout.commit.sha
}
```